A user who belonged to an RBAC group for only part of a UTC day still matches a filter on that group for that day. Get Chat Project Usage, the Claude API's chat project analytics endpoint for Claude Enterprise organizations with a `read:analytics` key, calls this time-of-usage attribution and applies it to the `rbac_group_id` dimension of `filter[]`. The group can be given as a bare UUID or as the `rbac_group_...` id seen in responses and in the spend-limits API. Projects are identified by `claude_proj_...` ids under `project_id`, and members by `user_...` ids under `user_id`.

```
GET /v1/organizations/analytics/apps/chat/projects?filter[]=rbac_group_id:{id}
```